Staff at a wholesale bakery chain report that Claude in Slack seems to lack some of the plugins their operations team set up. Every update succeeded, and no single plugin list is unusually long, so the developer who maintains the setup suspects a bug.

The total may be the cause. Claude Tag keeps plugins in Bundles, which attach to Slack channels and workspaces, and a session loads at most 200 plugins across all of its Bundles. Once it reaches 200, it loads no more.

The Claude Tag API (beta, Claude Enterprise organizations only) won't flag this on a read, because Get Bundle Plugins returns what a Bundle holds without showing whether a plugin loads. The developer should total the lists of the session's Bundles and trim them with Update Bundle Plugins. Sessions that start afterward use the new lists, and a removed plugin can't always be restored.